A parcel locker network is moving its support chat to Amazon Bedrock. The chat learns about jammed lockers partway through conversations, and the team hoped to use Claude Opus 5.6 for it, with a Managed Agents version to follow.

On Amazon Bedrock, mid-conversation system messages (a `role: "system"` message appended to `messages`) are available in the Messages API on nine models: Claude Fable 5.1, Claude Mythos 5.1, Claude Fable 5, Claude Mythos 5, Claude Opus 5.5, Claude Opus 5, Claude Opus 4.8, Claude Sonnet 5.5 and Claude Haiku 5.5. Claude Opus 5.6 is absent, as are Claude Fable 5.2, Claude Mythos 5.2 and Claude Sonnet 5.6, and no Managed Agents availability is listed. Claude Opus 5.5 is one supported choice. Amazon Bedrock (`bedrock-runtime`) is a separate listing that does include Claude Opus 5.6, through InvokeModel only and not Converse.